Tom manages purchasing for a state department whose licensing unit and inspections unit want separate Claude workspaces. The department funds both units from one pot, and Tom assumes that two workspaces must mean two pots of credits.

In Claude for Government they can draw on the same one. Each organization (the workspace with its own users, seats, spend caps and settings) is linked to exactly one billing account, which is the credit and seat pool that funds it. Several organizations can share one billing account, so licensing and inspections can both point to it. The reverse does not work: a single organization cannot be funded from two accounts. The tenant administrator picks the account in the **Billing account** field when adding each organization on the Organizations page, and contacts Anthropic to change it later.